"Can you look it up again tomorrow and send it over?" asks a developer at a car-rental platform. Her deployment pipeline isn't ready yet, and the primary owner is about to create the credential her reporting job will use against the company's Claude Enterprise organization.

That plan doesn't work. When an Enterprise Admin API key is created in claude.ai, the full secret is shown only once. The owner can't come back the next day and display it again.

The secret is the string that starts with `sk-ant-api01-`. It should be copied when it appears and stored in a secrets manager. So the two of them prepare an entry in the company's secrets manager first. The owner then clicks **Create**, copies the displayed secret, and saves it there immediately. The pipeline reads it from the secrets manager whenever the developer finishes building it.